**An agent stops starting sessions because of a tool name**

A developer at an online bookstore gave the support agent a custom tool, one that the store's own client answers, called `ant__lookup_order`. After the team upgraded self-hosted Claude Managed Agents from 0.17.0 to 0.20.0, that agent could no longer open a session.

The prefix is the cause. Every release after 0.17.0 disallows `ant__` at the start of a custom tool name, and any agent carrying such a tool is blocked from starting sessions.

The repair has three parts. First, the developer creates a new agent version in which the tool has another name, such as `lookup_order`. Next, coordinators (agents that direct subagents) and clients are pointed at that version. Finally, the client accepts both `ant__lookup_order` and `lookup_order` until the existing sessions have ended. Doing this work before the upgrade avoids the outage.